**`timeout_error` means the run's time is up**

`timeout_error` marks a Claude Managed Agents workflow run (beta) that reached the end of its lifetime. A workflow run is the background execution of a program that an agent wrote to run many agents. Its lifetime is 24 hours unless the agent set another one, and no event reveals a lifetime the agent chose. Pauses don't stop the clock, so the error can arrive while the run is paused, for example at the session's budget.